**Q: We fine-tune with TRL's SFTTrainer, and a teammate uses the Hugging Face Transformers Trainer. Can Claude's NVIDIA FLARE plugin help us turn that code into a federated job, and how does it go about it?**

Both trainers are covered by the `nvflare-convert-huggingface` skill in the NVIDIA FLARE plugin, listed in the Claude marketplace. The skill converts existing Hugging Face Transformers Trainer or TRL SFTTrainer training code into an NVIDIA FLARE (NVFLARE) federated job. Its description names three parts of the approach. The first is this call:

```
flare.patch(trainer)
```

The other two are local validation and job export. The starting point is training code that already exists, whether yours or your teammate's, and the result is an NVFLARE federated job.